Choosing between the two Claude offerings on Google Cloud involves no trade-off in measuring prompts ahead of a request. A team that wants to manage rate limits and costs with pre-send estimates gets the same coverage either way: the Messages API, on all models. That holds for the Google managed version of Claude Models on Google Cloud and equally for the Anthropic managed version. The feature that produces these estimates is called token counting.